**I saw something called AI Visibility - Automations.app on claude.com. What is it?**

AI Visibility - Automations.app is a plugin listed in the Claude marketplace on claude.com. Its listing describes it as a set of 14 evidence-based skills that deal with how things appear in the answers of AI assistants. The topics named are sampled AI answer visibility, prompt panels, brand mentions, citations, recommendations, competitive gaps, factual accuracy, variation and reporting across AI assistants. Among the included skills are ai-visibility-baseline, which defines a brand visibility baseline from sampled prompts and captured responses, and ai-visibility-executive-report, which prepares an evidence-linked briefing.